A research agent can read a file early in a run and still leave its details out of the final write-up, because the text is no longer in the conversation and the agent's notes on it were thin. That is the cost of tool-result clearing, the Claude API edit `clear_tool_uses_20250919` (beta `context-management-2025-06-27`). Once a result has been cleared, the agent either relies on its notes plus the surviving results or repeats the call, for instance running its `read_file` tool on the same path again.